No two Monday messages to Anthropic's account executives are alike, because each one is built from the accounts that its recipient owns. A rep opening Slack finds a direct message with three priority actions, relevant field events, contacts who have signed up for upcoming webinars, marketing content worth sharing, and further follow-up suggestions. These messages reach several sales segments and come from the Claude Code digest that Adam Ward created and that field marketing runs for all of sales.